**Four tools for HCPCS Level II coding**

Four connector tools support HCPCS Level II coding in the `procedure-coding` skill, part of Claude for Healthcare, Anthropic's experimental plugin in the anthropics/healthcare repository. They are `search_codes`, `lookup_code`, `validate_code` and `list_codes`. All four come from a single MCP (Model Context Protocol) connector that the skill must have in order to assign Level II codes, and that connector is called `hcpcs_codes`.